A technical writer, Leila, built a Claude Code skill that bundles 800 template files and takes 60 MB unpacked. It was too large to save to her Claude account, so she has been copying the folder between her two computers by hand.

Saving from `/skills` now fits her case. Claude Code 2.1.359 (January 5, 2027) added the upload: pressing Ctrl+Y on one of your own or the project's skills makes it usable in claude.ai and in Claude Code on your other computers. Claude Code 2.1.361 (January 6, 2027) then raised the limits to 2,000 files and 100 MB unpacked per skill, instead of 200 files and 30 MB.

Leila's skill is under both new limits, so on 2.1.361 she opens `/skills`, selects it and presses Ctrl+Y.